**Splitting a checkpoint's base64 signature value into selector and signature**

Passing the whole decoded base64 value of a signature line to a signature routine is wrong for checkpoints of the beta Access Transparency transparency log in the Compliance API. The value has two parts. Before decoding, a verifier drops any line that names something other than its own log origin. It then decodes the value and cuts off 4 leading bytes, leaving the signature. Those 4 bytes are looked up in the verifier key set, and a line with no matching held key is ignored. The field they match is the signing key's `key_hash`.